**Harmless shell commands are suddenly denied**

Petr's reporting agent only reads files, using commands like the one below. It had no approval step of its own, and after an upgrade such commands were denied.

```
ls $HOME/reports
```

Version 0.3.347 of the Claude Agent SDK for TypeScript made a breaking change here. Read-only or `acceptEdits` Bash commands that contain `$`, brackets, comments, assignments, newlines or non-ASCII letters go to `canUseTool`, the app's permission callback. Under `dontAsk`, or when there is no callback, they are denied.

Petr has two ways forward. He can supply a `canUseTool` callback that decides on these commands and avoid `dontAsk`, which denies them. Or he can steer the agent toward commands without those elements, for example by giving it literal paths. File names with accented letters also trigger the rule, since they contain non-ASCII letters.